**Classic PAT, MCP Registry, org namespace. Which scopes? I've ticked `read:user` and `read:org`.**

Keep `read:org` and drop `read:user`. For publishing under an organization's namespace on the MCP Registry (currently in preview), a classic GitHub Personal Access Token needs the `read:org` scope, which lets the registry read your organization role and confirm you are an Owner. The `read:user` scope is not required. Even a bare classic token with no scopes authenticates successfully, but it publishes to your personal namespace. Leave repository scopes unticked too, since the registry never touches your code. In GitHub Actions the token goes in the `MCP_GITHUB_TOKEN` secret, stored as an Environment secret when it is an organization token.